**`availableModels` in Claude Code settings**

`availableModels` is a model list key that does not follow Claude Code's usual list merging. When the managed settings that apply to you, meaning the settings your organization deploys, define this list, Claude Code ignores any entries you add in user, project, or local settings. There is one more case to know: some apps that embed Claude Code can supply their own model list instead.